A museum audio guide sends Claude many short visitor questions and one daily greeting. The developer wants a stopwatch on the greeting alone and has considered an `if` inside a shared function to single it out.

The Anthropic SDK can add middleware (code that runs around each send) to one request without changing the client. In Python, `with_middleware()` does this:

```python
import time

from anthropic import Anthropic


def logging_middleware(request, call_next):
    print(f"-> {request.method} {request.url}")
    return call_next(request)


def timing_middleware(request, call_next):
    start = time.monotonic()
    response = call_next(request)
    print(time.monotonic() - start)
    return response


client = Anthropic(middleware=[logging_middleware])

message = client.with_middleware(timing_middleware).messages.create(
    model="claude-opus-5-6",
    max_tokens=1024,
    messages=[{"role": "user", "content": "Hello, Claude"}],
)
```

This request runs both functions, while other requests on `client` run only `logging_middleware`. `with_middleware()` returns a copy sharing the client's HTTP client, so the copy must not be closed.